**We launch our own workers. Will the server copy session files to them?**

*Files API is on for our self-hosted Claude Managed Agents server, and uploads succeed.*

It won't. Workers that you start yourself need another way to move data in and out. Sandbox file copying, which places attached files under `/mnt/session/uploads` and lets clients download what an agent writes under `/mnt/session/outputs`, depends on how the sandboxes run:

| Setup | What starts copying |
|---|---|
| Docker Compose | Turning on the Files API |
| Kubernetes | Turning on the Files API, plus turning on copying as a separate step |
| Workers you start yourself | Nothing; use another way to move data |

The Files API is in preview on self-hosted servers.